**How many requests in a batch succeeded or failed**

Progress on a Message Batch can be read from the list of batches that the Claude API returns at `GET /v1/messages/batches`. The example List Message Batches response shows a separate tally for requests still `processing` (100), those that `succeeded` (50), those that `errored` (30), those `canceled` (10) and those `expired` (10). All five numbers are grouped in one object per batch inside `data`, and that object is called `request_counts`.